**Newcomer question: why are schemas limited at all, and how?**

*Just started with structured outputs on the Claude API. I heard schemas can be "too big". What does that mean in practice?*

The API compiles your JSON schemas, and more complex ones take longer, so it caps complexity to protect against excessive compilation times. There are three layers:

- **Explicit limit:** at most 256 tools with `strict: true` in a request. This is the only explicit one.
- **Internal limits:** these apply to the size of the compiled schemas, and exceeding them returns a 400 error.
- **Timeout:** as a final limit, compilation has a timeout of 180 seconds.

Meeting the first doesn't guarantee that you meet the other two. Some rules and limits also differ on Claude 5.5 and earlier models.